**Tracing a changed workspace spend limit (Claude Platform on AWS)**

Spend limits, whether for the organization or for each workspace, are among the settings that can be changed outside IAM. If one has moved, consider who can sign in to the Claude Console through `AssumeConsole`, an IAM action to grant only to principals who may see and act on the entire organization. The session type able to make such a change, and also to read request metadata on the **Logs** page, is one with the Admin role.